`gateway.drainSeconds` has two numbers worth remembering: 60 is its default, and 300 is the highest value that it takes. Both are in seconds. The value belongs to the Helm chart of the Claude Enterprise MCP tunnel stack, where it sets how long a stopping tunnel client gives its open calls to end. This excerpt from `values.yaml` raises it to the maximum under the existing `gateway` key:

```yaml
gateway:
  drainSeconds: 300
```